Agents, environments, vault credentials, and sessions all return to their backed-up state when you restore the database of a self-hosted Claude Managed Agents deployment. Nothing that was changed in them after the backup carries over. With the old server running and your client connected to it, repeat each of those later changes yourself before the sandboxes start. An agent that you had archived after the backup, for example, has to be archived a second time.